**Where do I read up on how Allow and Deny statements get evaluated for Claude Platform on AWS, and on setting up audit logs?**

Both topics live in AWS's own guides. Claude Platform on AWS uses AWS IAM for access control, with actions in the `aws-external-anthropic` namespace, so policy syntax and evaluation logic are explained in the AWS IAM User Guide: https://docs.aws.amazon.com/IAM/latest/UserGuide/introduction.html

Audit logging configuration is a separate subject, covered by the AWS CloudTrail User Guide: https://docs.aws.amazon.com/awscloudtrail/latest/userguide/

Use the first when writing or reasoning about a policy document and the second when configuring audit logging.